A warehouse software team wants to automate two chores. One is entering counts into an old desktop inventory program by clicking and typing. The other is filling in order forms on a supplier's website.

The Claude API offers a separate tool for each. The computer use tool takes screenshots and controls the mouse and keyboard in a desktop environment, so it suits the inventory program. The browser use tool navigates, reads, and interacts with webpages in your own browser environment, which matches the supplier site.

Both are Anthropic-schema client tools. Anthropic publishes the schemas and trains Claude on them, but the actions happen on the team's side. Claude Opus 5.6 (`claude-opus-5-6`) requests an action in a `tool_use` block, and the team's application carries it out on the desktop or in the browser and reports back with a `tool_result` block.